**Should I file an SDK bug? My Go logs show thinking blocks from Claude Sonnet 5.6 with nothing in them.**

No bug. On Sonnet 5+ (which covers Claude Sonnet 5.6), Opus 4.7+, Fable 5/5.1/5.2 and Mythos 5/5.1/5.2, the display of thinking is omitted by default. An `anthropic.ThinkingBlock` with an empty `Thinking` string is the expected result on those models.

The Anthropic Go SDK lets you opt in through the `Display` field of the adaptive thinking config:

```go
adaptive := anthropic.ThinkingConfigAdaptiveParam{Display: anthropic.ThinkingConfigAdaptiveDisplaySummarized}
// inside anthropic.MessageNewParams:
Thinking: anthropic.ThinkingConfigParamUnion{OfAdaptive: &adaptive},
```

Claude Sonnet 5.6 thinks even when `Thinking` is unset, but this opt-in is what gets you the thinking text to log.